`ANTHROPIC_IDENTITY_TOKEN_FILE` names the file from which the Anthropic SDK loads an Idira Secure Workload Access (SWA) JWT-SVID, the short-lived identity token exchanged for an Anthropic access token under Workload Identity Federation. The SDK rereads this file each time it needs a new access token. When a workload passes a token provider instead (a function that fetches the JWT-SVID from the SWA Agent), the timing is the same: the SDK calls that function whenever a new access token is needed.